**`next_page` cursor expiry**

`next_page`, the opaque pagination cursor returned by the legacy Claude Enterprise Get Per-User Cost endpoint (`GET /v1/organizations/analytics/user_cost_report`), does not last indefinitely. It can expire after the underlying data refreshes, which typically happens every 4 hours. A request that passes an expired cursor in the `page` parameter returns HTTP 410, and pagination must then restart from the first page.